**Seeing whether the statements tie**

A controller is handed a financial model produced by an automated agent and has to review it before sign-off. Her first question is whether the statements agree with each other, and she would like one place to see the answer.

The xlsx-author skill, part of the earnings-reviewer plugin in Anthropic's financial-services repository, requires Claude to include a Checks tab when it writes a workbook headless, that is, with no Office app open. The tab holds balance checks that tie the model out, meaning they confirm that related figures match. The skill's examples are that the balance sheet balances and that cash flow ties to cash, and its list is open to more. Results are surfaced as TRUE or FALSE. She can open Checks and look for any FALSE.